**Where to read the token after a pause**

An application that wants to continue a paused Claude API turn needs the value that represents the block left unfinished. That value is the resumption token, and it comes back under `stop_details` and not inside `content`. After a response stops at `max_tokens`, for instance, the application checks for the type `available` in `stop_details.resumption` and takes the token from there. This applies to requests that enabled Resumable Messages, a beta feature, and a short response might carry no token.